**Q: How do I confirm that a contractor's access to a Claude Design project was actually revoked?**

Look for a `design_project_member_removed` activity in the Compliance API feed. It is returned as a `DesignProjectMemberRemoved` object and records that a member's access to a Claude Design project was revoked.

```
GET /v1/compliance/activities?activity_types[]=design_project_member_removed
```

Three fields identify what happened. `design_project_id` is the project the member was removed from (for example "design_proj_01HX..."), `principal_id` identifies the member, and `principal_type` gives the kind of member: "account" for a user, "compartment" for a named access group, or "trusted_service" for an authorized agent. For an individual contractor, look for "account".